On Claude Sonnet 5.6, Claude Opus 5.6 and Claude Fable 5.2, the model's own choice of how much to think is in force at all times. Claude Haiku 5.5 and Claude Sonnet 5.5 use the same self-directed approach, though for those two it is not labeled always on. The approach is called adaptive thinking. Earlier models have a separate mechanism, a manual mode built on `budget_tokens`, which goes by the name extended thinking.